**`data_residency.allowed_inference_geos` in Update Workspace**

`data_residency` is the optional parameter of Update Workspace (`POST /v1/organizations/workspaces/{workspace_id}`, Claude API beta organization API) that holds the data residency configuration for the Workspace. Its field `allowed_inference_geos` states which inference geo values are permitted. The field takes an array of specific geos, drawn from `"global"` and `"us"`, or the string `"unrestricted"`, which allows all geos.

```json
{
  "data_residency": {
    "allowed_inference_geos": ["global", "us"]
  }
}
```